**When a teacher wants a slide deck or landscape poster**

A slide deck, a landscape poster or another document type may lie beyond what the bundled Word renderer can express. If the user has explicitly requested one, and only then, Claude generates it with code written from scratch and warns that this route takes longer. Consistency with the plan and worksheets is kept by drawing the material from `differentiation.json`, above all from `shared`. For work done on the canvas, the extra items become additional artboards. Anthropic's `k12-lesson-differentiation` skill treats this as its Word path fallback, bespoke generation code.